During a code review, a team lead sees that a junior colleague has pasted the value that checks Zoom's event signatures into a configuration file that ships with the browser front end. She wants to point to guidance on where the value belongs.

The Zoom plugin, a partner-built Claude plugin in the anthropics/knowledge-work-plugins repository, states it in the environment-variable reference of its webhooks skill: "Keep webhook secret in server-side secret storage only." A front-end file is not server-side storage, so the value has to move.

The secret in question is the Secret Token from Zoom Marketplace -> Event Subscriptions, held in `ZOOM_WEBHOOK_SECRET` or under its alias `WEBHOOK_SECRET_TOKEN`. It is used for HMAC signature verification of webhook payloads, the event messages Zoom sends to an app. The lead asks her colleague to remove it from the front end and place it in the server's secret storage.